Delete Bundle Credential is a beta endpoint of the Claude API, found in the organization-level Claude Tag API. Its method and path are:

```
DELETE /v1/organizations/claude_tag/bundles/{bundle_id}/credentials/{credential_id}
```

A call removes one credential from a Claude Tag Bundle, and it also removes the access to hosts that this credential gave. The operation is permanent, since the API offers no way to undo a deletion.